**My Linux box already runs a Claude Enterprise MCP tunnel stack out of a folder called `mcp-tunnel`. Is it fine to follow the Docker Compose setup again with the same folder name?**

Don't reuse it. The reference setup starts with `mkdir -p mcp-tunnel/config && cd mcp-tunnel`, and on your host that name is taken. A new install under the same name replaces the containers of the stack that is already running, and it can also overwrite that stack's files. Choose a different install name for the new deployment before you create its directory and `.env` file. On a host with no tunnel stack running from a directory named `mcp-tunnel`, this conflict doesn't arise.